**Protecting the system prompt and managed instructions from mods**

An organization may want its managed `CLAUDE.md`, its other managed instructions, and the system prompt to stay intact when users install mods, which are plugins executing code in Claude Code. Those are shielded from a user's mod, as are the result a mod receives on reading settings and the tool list and descriptions of an already connected managed MCP server. The protection comes from the built-in guard, `sec-default@builtin`, and holds only in sessions where that guard loads.